**Q: I hate reports full of jargon and vague praise. Does the growth-pulse skill in Anthropic's Small Business plugin have rules about wording?**

Several. Claude follows the structure in `reference/output_template.md` and includes only sections with real data. Numbers lead and words follow: "paid social drove 41 leads at USD 18 each, down from USD 31 last month" replaces "paid social performed well." Every number carries its comparison baseline. The specific campaign, product, channel or customer gets named, since "Some campaigns underperformed" is unusable. Marketing vocabulary the owner doesn't use is avoided, so "top of funnel velocity" becomes "how many new leads came in and how fast." A section with nothing worth saying reads "No material change."